A quantitative developer supporting an equity team wants to know when the graphics get made in a Claude-drafted first report on a company, and which tools produce them.

The answer is in the report template of the initiating-coverage skill, from the equity-research plugin in Anthropic's anthropics/financial-services repository. The template sets an order of work. First, Claude is to generate 20-30+ chart images using Python, with matplotlib or plotly, before creating the Word document. Then it is to insert the generated PNG or JPG chart files into that document at appropriate locations, using the DOCX skill. The charts must be actual images, and they are embedded within the text sections. For the developer, this means that the image files are supposed to exist before any `.docx` is built.